`CMA_consult_an_advisor.ipynb` is a Claude Managed Agents notebook in anthropics/claude-cookbooks that shows a mid-tier working agent consulting a stronger model mid-turn. The mechanism is an `advisor` roster entry placed in `multiagent.agents`:

```json
{"type": "advisor"}
```

The notebook covers the lifecycle of the `anthropic.advisor` thread on the primary stream, the per-consultation cost read from the advisor thread's `usage`, and the redacted delivery arm.